**Q: Hi! I'm building an admin screen that shows all the end customers we've registered with the Claude API, and I'd love to show them alphabetically. What sorting is available, and where do customers with no name end up?**

Alphabetical sorting is available. `GET /v1/user_profiles` lists the user profiles in your organization, newest first by default, and two types describe the sort:

```
UserProfileListOrderBy = "created_at" or "name"
UserProfileListOrder = "asc" or "desc"
```

`UserProfileListOrderBy` is the sort field. Its default is `created_at`, and `name` is the one for your screen. Sorting by `name` is case-insensitive, and profiles without a name sort last. `UserProfileListOrder` is the direction of the sort, either `asc` or `desc`.